An unset `prefix_mismatch_behavior` means different things on different Claude models. The field tells the Claude API what to do when the conversation ahead of a replayed `thinking` block has been edited. On 2026-10-14, Claude Haiku 5.5 was sent an edited history without the field and recorded a `thinking_mismatch_allowed` entry, which notes the failed check without rejecting the call. On 2026-11-25, Claude Fable 5.2 on the Claude API answered such a request with a 400, whether or not the beta header was present.